**Q: I like to stash my own metadata in YAML, like `owner_team: platform`. Will the Claude Enterprise MCP tunnel proxy ignore an extra key like that?**

With the reference Docker Compose config, it won't. That config sets `local_tunnel_client: true` in `config/mcp-proxy.yaml`, and with this setting the proxy (`mcp-proxy`) refuses unknown keys in that file. A key you made up, such as `owner_team`, counts as unknown, and so does a misspelling of a real key, such as `listen_adr`.

Put notes in YAML comments instead:

```yaml
# owner team: platform
listen_addr: ":8080"
log_level: info
local_tunnel_client: true
```

If the proxy rejects the file after an edit, check the spelling of each key you touched.